**Is a method list on a Claude Tag allow entry a hard guarantee?**

*I want only `GET` and `POST` reaching our ticket host. Experienced with proxies, new to this API. Which entry type, and can anything bypass it?*

Use an allow entry that names the host and lists the methods you want, chosen from `GET`, `HEAD`, `POST`, `PUT`, `PATCH`, `DELETE` and `OPTIONS`:

```json
{
  "match": {"hosts": ["tickets.example.com"], "methods": ["GET", "POST"]},
  "action": {"type": "allow"}
}
```

Don't treat it as absolute. A request with some other method still gets through when a credential or a second allow entry matches it, so review those for the same host. The Claude Tag API is a beta restricted to Claude Enterprise organizations.